**We want every employee to sign in to AWS inside Claude Desktop with their own IAM Identity Center account. I assumed I'd pick Bedrock Mantle and turn on SSO, but I can't find the option. Where is it?**

It doesn't exist for that provider. In Claude Desktop on 3P (third-party inference), the Bedrock Mantle provider accepts a bearer token and nothing else. It has no in-app AWS sign-in, and named AWS profiles aren't supported either. If per-user IAM Identity Center authentication is a requirement, choose the standard Amazon Bedrock provider rather than Mantle. Mantle fits deployments where authenticating with a bearer token is acceptable.